Reviewing an older provisioning script for a real-estate listings service, an engineer notices that the tunnel endpoint it calls carries a deprecation notice, although the script still runs.

That script uses the previous Admin API surface for MCP tunnels on Claude Platform (research preview). The old surface continues to work during a migration window. Moving to the current Tunnels API takes three changes:

| Item | Previous | Current |
| --- | --- | --- |
| Path | `/v1/organizations/tunnels` | `/v1/tunnels` |
| Beta header | `mcp-tunnels-2026-05-19` | `mcp-tunnels-2026-06-22` |
| Token scope | `org:manage_tunnels` | `workspace:manage_tunnels` |

The beta value goes in the `anthropic-beta` header. The scope belongs to the access token obtained through Workload Identity Federation (WIF), so the engineer has to update the token's scope as well as the URL and header in the script.